Companies that run several Slack workspaces under one umbrella won't find that umbrella among the resources of the beta Claude Tag API for Claude Enterprise: channels get `slch_` IDs and workspaces get `slws_` IDs, but the grouping gets none. It still affects ownership. As long as your organization's connection to it is active, every member workspace is yours unless another organization has connected it, and a member workspace that has been set up gets ordinary treatment. Slack calls this grouping an Enterprise Grid.